**`session.deleted` event**

`session.deleted` is the Managed Agents event (beta, Claude API) emitted when a session has been deleted. It terminates any active event stream for that session, and nothing more is emitted for the session afterward. The object, `BetaManagedAgentsSessionDeletedEvent`, has only three fields: `type`, `id` and `processed_at`, the date-time at which the deletion happened.

```json
{
  "type": "session.deleted",
  "id": "<event id>",
  "processed_at": "<date-time of deletion>"
}
```